A fresh credential is sitting in the cluster, but a greenhouse-automation startup still sees expiry warnings for its irrigation-planning agents. The developer ran the Helm upgrade an hour ago and stopped there.

What is missing is a restart of the dispatcher, the part of self-hosted Claude Managed Agents on Kubernetes that polls the server for work and gives each session a sandbox pod. The server chart's `helm upgrade` stores a new environment key in the Secret when the old one expires within 60 days. Restarting the dispatcher is what gets it to read that key:

```bash
kubectl -n cma rollout restart deployment/cma-dispatcher
```

The same command closes the other renewal too. After the team renews the dispatcher's certificate, which is valid for 825 days, by repeating the install's `openssl` command and the two `kubectl` commands that follow it, the dispatcher is restarted in exactly this way.